A freelance illustrator already uses Claude to plan her week. Tax season is coming, and she wonders whether she could also get a sense of her refund through Claude and find a person to ask about it.

The Claude marketplace lists a plugin that addresses both needs: Intuit TurboTax. Its listing sums it up as a way to "estimate tax refunds and connect with live tax experts." The first half of that phrase matches her question about the refund, and the second half matches her wish for a human to consult.

To use it, she opens the listing at claude.com/marketplace/plugins/intuit-turbotax and selects "Add to Claude." Connecting means that she agrees to the Intuit TurboTax Terms of Service and acknowledges Intuit's Global Privacy Statement.